Strict tool use is what a formerly forced tool moves to on Claude Sonnet 5.6, which rejects a `tool_choice` of type `any` or `tool`. You enable it with `strict: true` on the tool, and every object in the tool's schema gets `additionalProperties: false`. Only a subset of JSON Schema is supported, so update the schema keywords and the response handling for that tool. Reserve `strict: true` for the tools that need it. The MCP, computer use and browser use toolsets don't accept the flag.